**Textbook passage: a two-state switch that lives in the conversation**

Some agent behaviors should persist for a stretch of a session and then end. Anthropic's orchestration mode example for the Claude API, written in Python for `claude-opus-5-6`, treats one such behavior as a switch with two states. In the on state, the model is directed to give every substantive request maximum thoroughness: it scouts the task on its own and then, by default, distributes the work to parallel subagents. The state holds across requests until it is switched off.

The state is communicated through mid-conversation system messages, which are system messages added after the conversation has begun. Because the switch travels in those messages, the top-level `system` field stays unchanged and the cached prefix survives each transition. The technique is limited to models and platforms that support mid-conversation system messages.

Three strings mark the lifecycle. `MODE_ENTER` is the full text and is sent one time, on activation. The other two are shorter:

```python
TURNS_BETWEEN_REFRESHERS = 10
MODE_REFRESH = "Orchestration mode is still on. Use the Workflow tool; see its standing consent section."
MODE_EXIT = (
    "Orchestration mode is off. The Workflow tool's standard opt-in rule applies again."
)
```

The refresher is repeated only after several user turns, and the exit notice is sent one time, on deactivation.

A single orchestration tool, Workflow, serves both states, because its description holds both rules. The opt-in rule allows the tool when the user explicitly asks for a workflow or when a system message confirms the mode. Standing consent tells the model to author and run a workflow for every substantive task without asking first, and it is valid only while the mode is on. After `MODE_EXIT`, per-request opt-in governs again.